# Checklist with go/no-go gates: putting a new CA on an MCP tunnel

Requests to a Claude Enterprise MCP tunnel fail unless the certificate authority (CA) behind the deployed server certificate is active on the tunnel. If you use your own certificates, complete this list before deploying anything that the CA issued.

**Prerequisites**

- [ ] OpenSSL 3 is available.
- [ ] An Owner or Primary Owner can help.
- [ ] `ca.crt` comes from a CA dedicated to this tunnel and meets the CA certificate requirements.

**Gate 1: fingerprint recorded**

- [ ] In the directory that holds `ca.crt`, print its SHA-256 fingerprint:

```bash
openssl x509 -in ca.crt -noout -fingerprint -sha256 | cut -d= -f2 | tr -d : | tr A-F a-f
```

You will run this command again in later tasks, to confirm that the CA is still active.

**Gate 2: certificate added**

- [ ] `ca.crt` went to the Owner, and the CA key stayed secret.
- [ ] The Owner opened the tunnel's page from **Organization settings > Tunnels** in claude.ai (https://claude.ai/admin-settings/tunnels) and added the file with **Add certificate**.

**Gate 3: fingerprints compared**

- [ ] The Owner copied the full fingerprint from the newly added row.
- *Go:* it equals the value from gate 1.
- *No-go:* it differs. The Owner revokes that one row and adds the file again. Other rows are left alone, since revoking a CA in use makes requests fail.

**Gate 4: wait completed**

- [ ] 1 minute has passed, because a new CA can take time to apply.

After gate 4, continue with the task that needed the CA.